A DJ expects visuals made with code to arrive on a black page with a moody custom palette for the controls. She is curious what look Claude is actually instructed to give the interface. Anthropic's algorithmic-art skill, in the anthropics/skills repository, fixes the appearance through its template, `templates/viewer.html`.

Claude is told to keep the Anthropic branding: Poppins/Lora fonts, light colors and a gradient backdrop. The sidebar layout is to be maintained as "Seed → Parameters → Colors? → Actions," where the question mark shows that the Colors section is optional.

Four things are listed to avoid: creating HTML from scratch, inventing custom styling or color schemes, using system fonts or dark themes, and changing the sidebar structure. A dark interface is therefore outside the skill's instructions. What Claude replaces is the p5.js algorithm and the parameter controls.